# On-Call Runbook: A Workflow Session Has Stopped Making Progress

Use this runbook when a Claude Managed Agents session (beta, `managed-agents-2026-04-01`) with workflow runs shows no movement. A workflow run is the server's background execution of a multi-agent program that the agent wrote, and each of its agents works in a session thread.

## Check 1: an unanswered confirmation

Search the events for `agent.tool_use` or `agent.mcp_tool_use` with `evaluated_permission` set to `ask`. A client that handles only custom tools never answers these built-in and MCP calls, so it needs a branch for them. Do not clear the backlog with code that approves everything, because the agent's `always_ask` tools would then act as `always_allow`.

## Check 2: a queue behind one approval

Find out whether the client processes tool calls one at a time. If it does, a single pending human approval holds up every other call. Before the approver answers, consider whether the call has closed, which can happen after an interrupt or once the server archives the thread. A sequential client runs the tool even when the call has closed.

## Check 3: a lasting `retries_exhausted`

This stop reason marks an agent turn that failed on an error. The server may start a new turn by itself when a finished run's result is unread, so confirm first that the session has stayed idle. Then:

1. Read the `session.error` event that preceded the idle.
2. Fix the cause that it reports.
3. Send a `user.message`, or collect each run's `result` yourself.